**How to pick a default effort setting, following Deloitte and Factory**

An effort setting determines how much a model reasons, checks and explores before it answers, and more effort often means more tokens. These steps draw on how Deloitte and Factory tested Claude Opus 5.5.

**Step 1: Choose work you do regularly.** Deloitte uses two staples of its consultants' work, code review for bugs and business problem analysis that ends in a recommendation.

**Step 2: Set a quality standard per task, then look for the lowest setting that consistently meets it.** Read the errors as well as the average. "One missed bug or one bad calculation can matter," said Carl Bennett, CIO of Deloitte Consulting LLP.

**Step 3: Add human time to the cost.** Deloitte counts the time people spend reviewing and correcting the work. Bennett's point is that a cheaper answer can still make the job cost more if it must be run again or takes longer to fix.

**Step 4: Weigh what customers experience.** At Factory, which builds AI coding agents for the enterprise, effort affects both what customers pay and how long they wait. "We default to the reasoning level that best balances cost and results," said Zimu Li, Member of Technical Staff at Factory.

**Step 5: Let a new model change the default.** Factory's balance point had historically been high effort. Its internal evals showed Opus 5.5 at medium matching Claude Opus 5 at high with 20 to 25% fewer output tokens, so Opus 5.5 became the first Anthropic model Factory would default to at medium effort.

**Step 6: Repeat for new work.** Deloitte reruns its evaluation for each new type of work.